When a colleague needs to call the Claude API, the right move is for that colleague to get a separate credential, not to borrow an existing one. The same caution applies when asking for help: a forum post, an email or a support ticket should leave the credential out, including a ticket that goes only to Anthropic. The secret in question is the Claude API key, which is treated like a password and never shared.